Repeating a failed message read changes nothing in two situations for a platform that offers Enterprise Frontier Safeguards (EFS) to its customers. In the first, the message is in the organization carrying customers' traffic and the credential is an access token. In the second, the message comes from a workspace with a current or former link to a user profile, which no key or access token can read. Both end in a 404 error that persists.